**Q: The basic request parameters are already fixed for our move from Claude Haiku 4.5 to Claude Haiku 5.5. Anything in the agent loop itself that can still bite us?**

Two things. The first is computer use: on the Claude API and Google Cloud, Claude Haiku 5.5 needs the `computer_toolset_20260801` toolset, so an agent that operates a computer there has to switch its tool definition to that toolset.

The second is how the loop handles history. Claude Haiku 5.5 has preserved thinking, under which editing earlier turns invalidates replayed thinking blocks, meaning the thinking blocks from previous responses that you send back with the conversation. Look for any code that rewrites or trims past messages while still replaying those blocks, and leave earlier turns unchanged when the blocks need to stay valid.